**Reaching Amazon Bedrock from Office without AWS credentials**

Employees don't need AWS credentials of their own to use Claude on Amazon Bedrock from the Claude Office add-in. Their Microsoft work account is the sign-in. It yields a Microsoft Entra ID token, and the add-in presents that token to assume an AWS role set up by the admin before it sends calls to Bedrock. Claude for Microsoft 365 calls this connection path Bedrock direct.